`page` and `next_page` handle pagination for List Agent Versions, the beta Managed Agents endpoint of the Claude API at `GET /v1/agents/{agent_id}/versions`. `page` is an optional string query parameter that takes a pagination cursor. `next_page` is a response field that contains the cursor for the following page, and it is null when no more results exist. Both cursors are opaque values.

```
GET /v1/agents/{agent_id}/versions?page=<next_page value>
```